To pre-approve a Claude Agent SDK custom tool in `allowedTools`, you list a name built from two pieces: the key under which its server appears in `mcpServers`, and the tool's name. Characters in that key such as dots or spaces are swapped for underscores. Prefix the result with `mcp` and join the pieces with double underscores, so key `weather` and tool `get_temperature` yield `mcp__weather__get_temperature`. This string is the tool's fully qualified name, following the pattern `mcp__{server_name}__{tool_name}`.

```typescript
mcpServers: { weather: weatherServer }, // weatherServer: the server holding get_temperature
allowedTools: ["mcp__weather__get_temperature"]
```